An existing Anthropic commitment can be put toward Lovable, a software creation platform for building full-stack apps and websites through conversation. The option applies to organizations that already hold such a commitment, and the purchase is made through the Claude Marketplace, where Lovable is listed as an app building platform powered by Claude.